**My connector's intake form has 80 fields. In a Claude chat, will the person see all of them?**

Don't count on it. For Model Context Protocol (MCP) elicitation, where a remote server asks the person for input during a tool call and Claude builds a form from the server's schema, a Claude chat conversation has a limit of 64 fields per form on specification version 2026-07-28. With more than 64, Claude can refuse the form, or it can drop the extra fields.

Cut the form to 64 fields or fewer, or split it into two requests, staying within four requests per result and 10 per tool call. Validate every answer on your server as well. Claude Code on the web also has a 64-field limit.